**Q: Hookify conditions only do regex, right?**

No. Regex is the most common choice, but conditions in the hookify plugin from Anthropic's claude-plugins-official repository support six operators. The operator is the part of a condition that says how a field is compared with the pattern:

- `regex_match`: the pattern must match (most common).
- `contains`: the string must contain the pattern.
- `equals`: the string must match exactly.
- `not_contains`: the string must not contain the pattern.
- `starts_with`: the string starts with the pattern.
- `ends_with`: the string ends with the pattern.

This condition, for example, uses a plain substring check rather than a regex:

```yaml
conditions:
  - field: new_text
    operator: contains
    pattern: KEY
```